**Clearing Claude Code's apt and dnf repository files**

Removing only the package is half of the job on a Linux system that got Claude Code from apt or dnf, since the repository configuration has to be deleted as well. On a dnf system, run `sudo dnf remove claude-code` and then `sudo rm /etc/yum.repos.d/claude-code.repo`. On an apt system, run `sudo apt remove claude-code` and then `sudo rm /etc/apt/sources.list.d/claude-code.list /etc/apt/keyrings/claude-code.asc`. The two commands for each manager form its Claude Code uninstall procedure.